**Q: MCP skills: URI isn't in the list. Does it exist? What error if not?**

It might exist. In the MCP Skills extension (`io.modelcontextprotocol/skills`), a known skill URI can be loaded without listing at all, and a skill missing from `skills/list` may still be served, since servers are allowed to return empty or partial listings. The way to find out is to call `skills/get` with the URI.

If the URI is unknown to the server, `skills/get` returns error `-32602` (Invalid params), and loading stops there. An unlisted skill and an unknown skill are therefore different cases: the first can be loaded normally, and the second ends in that error.